Before letting her staff attach a search research tool to Claude, Hannah, who manages a small marketing agency, has three questions. What is needed to begin, how much data will the team be able to reach, and could the tool wipe out client work or post something unasked? The marketplace listing for the Ubersuggest plugin for Claude addresses each one. A user gets started by connecting their Ubersuggest account. Data access then follows the limits of that user's Ubersuggest plan, so the plan determines what the team can retrieve. On the third point, the listing states that the connector "never deletes projects or publishes anything on your behalf." The plugin can still make additions, since it is able to create projects and add tracked keywords and competitors to them.